Writing a thin typed wrapper around the Claude API for his logistics company, a backend engineer needs to know what his lookup function should accept and what it should hand back. He has been passing a loose dictionary of options and is unsure which ones are needed to identify an agent's run.

For Managed Agents, the beta Get Session endpoint settles the signature. The route `GET /v1/sessions/{session_id}` has a single path parameter, `session_id`, and its type is string. The return value is a `BetaManagedAgentsSession` object, the API's representation of a Managed Agents `session`. His function therefore takes one string, such as `sesn_011CZkZAtmR3yMPDzynEDxu7`, places it in the URL path and parses the response as that object.

```bash
curl https://api.anthropic.com/v1/sessions/$SESSION_ID \
    -H 'anthropic-version: 2026-10-21' \
    -H 'anthropic-beta: managed-agents-2026-04-01' \
    -H "Authorization: Bearer $ANTHROPIC_API_KEY"
```